# Code review: a C# chat console that prints whole events

**Pull request goal:** show Claude's reply progressively, using the C# SDK's tool runner (beta), the helper that runs tools and manages the conversation automatically.

**Submitted loop:**

```csharp
await foreach (var stream in runner.Streaming())
{
    await foreach (var streamEvent in stream)
    {
        Console.WriteLine(streamEvent);
    }
}
```

**Approved as is.** The nesting is right. `runner.Streaming()` returns a nested async sequence containing one inner stream for each API call, so the outer `await foreach` steps through turns and the inner one steps through that turn's events.

**Comment 1: extract the text.** The user should see text, and this code writes every event object. Two checks narrow an event to text: `TryPickContentBlockDelta` confirms that the event is a content block delta (an incremental piece of content), and `TryPickText` on its `Delta` confirms that the piece is text. The string is then in `textDelta.Text`.

**Comment 2: place the line break per turn.** Use `Console.Write` for fragments and emit one newline after the inner loop.

**Revised version,** where `calculateSumTool` is the tool defined elsewhere in the project and is passed in a list as the second argument to `ToolRunner`:

```csharp
var client = new AnthropicClient();

var runner = client.Beta.Messages.ToolRunner(
    new MessageCreateParams
    {
        Model = Model.ClaudeOpus5_6,
        MaxTokens = 1024,
        Messages = [new BetaUserMessageParam { Content = "What is 15 + 27?" }],
    },
    [calculateSumTool]
);

await foreach (var stream in runner.Streaming())
{
    await foreach (var streamEvent in stream)
    {
        if (
            streamEvent.TryPickContentBlockDelta(out var deltaEvent)
            && deltaEvent.Delta.TryPickText(out var textDelta)
        )
        {
            Console.Write(textDelta.Text);
        }
    }
    Console.WriteLine();
}
```

Events that fail either check are skipped by the `if` condition.